**Four developer steps before an agent can call a protected MCP server**

An agent in self-hosted Claude Managed Agents may need to reach an MCP server that an authorization server protects. Its developer adds the MCP server to the agent's definition, gets the agent allowed at the authorization server, stores a credential of type `wag` in a new vault, and then inspects the response that the credential request returns. The sequence is done per agent, so two agents calling the same MCP server each go through it. These steps give an agent access through workload authorization grants, which are in beta.